**Q: Long prompts on Claude Haiku 5.5 already cost more. Surely the US-only inference markup is figured on the normal price and doesn't stack?**

It does stack. Claude Haiku 5.5 has higher long-context prices for prompts over 100,000 tokens, and when you set `inference_geo: "us"` to keep inference on US-based infrastructure, the 1.1x multiplier is applied to those higher prices.

To estimate a request, first work out which price applies. A 60,000-token prompt uses the regular Claude Haiku 5.5 rate, while a 180,000-token prompt uses the long-context rate. Then multiply by 1.1 if the request runs US-only. With `inference_geo: "global"` there is no data residency multiplier, although a prompt over 100,000 tokens still falls under the higher long-context prices.